The National Domestic Workers Alliance chose Claude for its Ask Aya tool mainly on privacy grounds, according to Anthropic's case study. Chief Strategy and Impact Officer Alistair Stephenson said that Anthropic's public emphasis on safety was "our entryway into the conversation." From there, privacy was the deciding factor. The workforce that Ask Aya serves includes vulnerable communities, so the security of user data was the first thing the team evaluated when choosing a model.